**Q: Is there a BAA-covered way for our organization to look back at members' Claude Code and Cowork sessions, and how far back does it go?**

The Compliance API provides this. In a Claude Enterprise organization with the HIPAA configuration applied, Claude Code (local mode) and Cowork (local mode) sessions appear in the Compliance API, and the Business Associate Agreement (BAA) covers that access. Local mode means the terminal, the Code tab of Claude Desktop, or Cowork in Claude Desktop, running on a member's own computer.

Three conditions apply. The Compliance API must be turned on for your organization. Sessions are readable for up to 30 days. Claude Code sessions aren't captured while your organization has zero data retention (ZDR) for Claude Code.